Amara does quarterly housekeeping for her platform team's repositories, one of which began as a fork of Anthropic's On-Call Kit. She has an hour and does not want to compare dozens of files against the original project. Which one deserves the look?

`CLAUDE.md`. The On-Call Kit's README calls it the one file worth diffing against upstream (the original anthropics/oncall-kit repository) occasionally, because it holds the kit's safety rules. Those rules include the fixed division of labor: Claude gathers evidence, proposes, verifies and communicates, while humans decide what to mitigate and when.

The rest of her fork is expected to diverge as the team's playbooks grow, so differences there are normal. Amara can diff her repository's `CLAUDE.md` against the upstream copy, check the rules block that installation merges in verbatim, and leave the playbooks as they are.